Setup of Enterprise Frontier Safeguards (EFS), in beta on Claude Models on Google Cloud (Anthropic managed), runs in three parts. First, you add cloud resources, meaning your storage bucket and encryption key. Second, you turn on EFS for a workspace. Third, you check your setup. Planning belongs ahead of all three, since some of the choices can't be undone afterward.